A pre-send check of input size is something a Messages API application on Claude Platform can build in and a Managed Agents application cannot. The check relies on token counting, which returns an estimated input token total for a message. Token counting is marked Available for the Messages API, with model coverage that varies by platform, and marked Not available for Managed Agents.